**Worked example: a platform adds Claude Opus 5.6 under Legacy ZDR**

A company runs a platform that offers Claude to its own customers through the Claude API, and it already has a legacy zero data retention (Legacy ZDR) arrangement. It plans to adopt Claude Opus 5.6 with three features: citations, effort, and the Files API.

*Model eligibility.* An engineer sees "Yes" for citations and effort in the ZDR column of the feature eligibility tables, whose possible values are "Yes", "Yes (qualified)" and "No". That rating isn't sufficient yet. Claude Opus 5.6 is a Covered Model, one that requires 30-day retention unless the organization qualifies otherwise, and a Legacy ZDR "Yes" extends to it only after the organization qualifies to use the model under Legacy ZDR.

*Terms.* As a platform, the company needs its account team to confirm eligibility. It also has to accept the Platform Zero Data Retention terms, unless something it signed earlier covers Claude Opus 5.6. Had the account team confirmed that all its offerings are non-promptable, those offerings could proceed without the terms. Compare an organization that isn't a platform and has an account team: after confirmation, it signs nothing more for internal use or non-promptable offerings, and accepts the terms only before using the model in promptable offerings that earlier terms don't cover.

*Feature check.* With eligibility settled, citations and effort on `/v1/messages` fall within the arrangement. The Files API at `/v1/files` is rated "No". The company can't expect the API to refuse uploads, and data handled by the feature sits outside Legacy ZDR under the Files API's own policy: files remain until they are explicitly deleted or reach their configured expiration.